The team behind a customer-support chatbot builds a "usage by owner" report for its Claude Console organization. Most lines name a person or a service, but the line for an older batch job shows only a key.

Key type explains the difference. In the beta Usage and Cost Analytics API, `actor` is who a request is attributed to. Personal keys and service account keys act as the user or service account they are linked to, so that identity appears as `actor` while `api_key_id` holds the key's ID. Workspace keys (legacy) have no linked identity. For them the key itself is the `actor`, and `api_key_id` again holds its ID.

Grouping by both fields in the Python SDK shows owner and key side by side:

```python
client = anthropic.Anthropic()

rows = client.beta.organization.analytics.usage.list(
    starting_at="2026-09-01T00:00:00Z",
    ending_at="2026-09-08T00:00:00Z",
    group_by=["actor", "api_key_id"],
)
```